**Odd one: my heavily cached workload on Claude Mythos 5 costs more than a teammate's near-identical one on Claude Fable 5.1. I thought the prices matched?**

Input and output prices do match, along with tier and limits. Cache reads are the difference. Claude Mythos 5 (`claude-mythos-5`) and Claude Fable 5 (`claude-fable-5`) both charge $1 per million tokens read from cache, while Claude Fable 5.1 charges $0.25, a quarter as much. Reading 100 million cached tokens therefore costs you $100 and your teammate $25.

Anthropic still serves both older models, and you can keep selecting them by id. For new work, `claude-fable-5-2` is the preferred choice.